**Which numbers does the Claude Cookbook use to score a RAG pipeline?**

Five metrics appear in the results of the Claude Cookbook guide on Retrieval Augmented Generation (RAG), which Anthropic published on July 2, 2024:

- Average precision
- Average recall
- Average F1 score
- Average Mean Reciprocal Rank (MRR)
- End-to-end accuracy

The guide uses them to compare its improved pipeline with a basic RAG pipeline. Four are reported as averages in decimal form, and end-to-end accuracy is given as a percentage. They belong to an evaluation suite that measures the retrieval pipeline and end-to-end performance independently.